**Claude API span delivery shows "HTTP error (status 401)" for one destination and "HTTP error (status 404)" for another. Meaning?**

These are responses from your OTLP endpoint when the Claude API tried to deliver OpenTelemetry spans to it, and they point to different settings on the destination.

Status 401, like status 403, most likely comes from a wrong authentication header, so recheck the header that you gave the destination. Status 404 most likely comes from a wrong path, in either the **OTLP endpoint URL** or the **Traces endpoint URL**.

To fix either, open the destination from the OpenTelemetry settings page in the Claude Console, correct the setting, and click **Save**.